**`AWS_WEB_IDENTITY_TOKEN_FILE` is not the Anthropic token**

`AWS_WEB_IDENTITY_TOKEN_FILE` exposes the path of the IRSA (IAM roles for service accounts) token. The EKS pod identity webhook projects that token automatically when it detects the `eks.amazonaws.com/role-arn` annotation. It carries `aud: sts.amazonaws.com` and serves AWS role assumption and AWS API calls. It is not meant for the Claude API's Workload Identity Federation exchange, which needs a second token projected with `audience: https://api.anthropic.com` and mounted at a dedicated path.